An AI tutor needs two key components, in the view of one founder in the field. The first is a platform that delivers automated instruction at scale. The second is educational content developed for that platform. This two-part description comes from Tim Novikoff, who founded Super Teacher, an AI tutoring platform for elementary schools, and who gave it in Anthropic's case study about his company's use of Claude.